**Per-user accounts versus one shared identity in Slack**

Linking a personal claude.ai account and getting a session spawned for each request describes the first generation of the Claude app in Slack, which is called Legacy and has been retired. The generation that followed replaced per-user linking with a single agent identity holding org-level service credentials, and it keeps one shared, persistent session for each thread. That second generation is Claude Tag.